The Box connector for Claude lists six tools for handling files and folders in Box. Three retrieve information: `get_file_content`, `get_file_details` and `get_folder_details`. Three add to Box: `upload_file`, `upload_file_version` and `create_folder`. Existing Box permissions apply to their use, and binary file uploads and downloads require an administrator to enable the relevant Box MCP Server tools.